**Q: Our engineers complain that every ticket we send them says "high impact." How does the customer-escalation skill in Anthropic's customer-support plugin measure impact?**

It tells Claude to quantify business impact along five dimensions:

- **Breadth:** how many customers or users are affected, and whether that number is growing.
- **Depth:** whether they are blocked or only inconvenienced.
- **Duration:** how long the issue has been going on.
- **Revenue:** whether ARR (annual recurring revenue) is at risk or pending deals are affected.
- **Time pressure:** whether there is a hard deadline.

This assessment is the third step of the customer-escalation workflow. It follows context gathering and precedes the choice of which team receives the escalation.